**Q: Our company keeps its books in freee. Is there anything that lets Claude work with it, and who is behind it?**

Yes. The Claude plugin marketplace on claude.com lists a plugin called freee, described there as the official freee plugin. It lets Claude work with freee Accounting, freee HR, freee Invoice and other freee products. The connection runs through the freee Remote MCP server. MCP, the Model Context Protocol, is the protocol through which Claude reaches outside tools and services. The listing also says that the plugin comes with API references and task recipes, and it has an "Add to Claude" link for adding the plugin.